**Q: Tapped "Always allow" for voice recordings in Claude by accident. How do I change it?**

Open Settings > Privacy in Claude Mobile (iOS or Android). There you can switch from "Always allow," which shares eligible conversations with Anthropic automatically, to "Ask each time," which lets you decide per conversation. To stop sharing new recordings altogether, turn off **Allow us to use your voice data**.

If you're in voice mode, the settings button in the bottom left corner gets you to the same place. Turning the setting off doesn't remove recordings you've already shared; tap "Delete shared recordings" for that. The setting doesn't appear on the web or in Claude Desktop.